Claude API user profiles give Anthropic a per-customer view of the traffic that your organization sends. An end customer is a customer who uses Claude through your product or platform. With a user profile for each one, Anthropic can tell that customer's API requests apart from your own usage and from the requests of your other end customers. Creating and using user profiles does not require you to share identifying information about those customers with Anthropic.